`no matching host key type found` can come back from the SSH or SFTP check for the Claude Desktop older-servers change, which has steps for Claude for Government and Claude Desktop on third-party (3P):

```bash
ssh -o "KexAlgorithms=-diffie-hellman-*,mlkem*,sntrup*" -o "HostKeyAlgorithms=-ssh-dss*,ssh-rsa*" -p 22 git.example.com
```

The fix is to add a 384-bit ECDSA host key alongside the server's current keys and to update any client that pins the server's fingerprint. If the server's `HostKeyAlgorithms` setting doesn't allow ECDSA, also add the new key's type to that setting, such as `ecdsa-sha2-nistp384`. Run the check again afterward.